**A debug message that echoes too much**

To speed up troubleshooting, a developer at a ticketing company made her seat-lookup tool repeat the whole incoming request, login token included, whenever it fails. She assumes that something downstream strips the token out.

That assumption is unsafe in self-hosted Claude Managed Agents. Her tool is an MCP server, a service that answers an agent's tool calls. When an MCP server writes an access token into an answer, such as a tool result, the Managed Agents server doesn't always remove it. A token that stays becomes part of the session history. From there it reaches the inference provider that answers model calls, the workers that run the agent's tools, the database, its backups, and anyone who can read the session.

She should stop echoing the token. Deleting the session through the API clears its history from the database, but the delete doesn't reach backups.